Priya maintains an internal tools repository and has five cleanup jobs that don't depend on one another. She worries that handing them all to one conversation will mean waiting for them in sequence and then untangling a mixed result at review time.

Claude Tag in Slack avoids both problems when she asks Claude, from a channel thread, to open one thread per task. Every new Slack thread runs its own session, meaning a separate run of Claude's work, and each session has its own sandbox, an isolated workspace. Because the sessions are separate, the five tasks run at the same time. Priya can also review each one on its own: she opens the thread for the first cleanup job, reads what Claude did there, and then moves to the next thread.